**Honestly, the approval pauses in Claude Managed Agents slow my Rust pipeline down. Is it fine to make `approve` just return `true`?**

No. Never allow every paused call. Under the `auto` permission policy a tool call can pause for your approval, and `approve`, the function you write for the event-streaming loop, makes that decision. It has two legitimate ways to decide: ask a person, or apply a rule of your own to the tool's name and input. When nobody is watching the run, it should deny.

```rust
fn approve(name: &str, input: &serde_json::Value) -> bool {
    if !someone_is_watching() {
        return false;
    }
    ask_operator(name, input)
}
```

`someone_is_watching` and `ask_operator` are your own helpers. The Anthropic Rust SDK's session event methods are under `client.beta()`, and `serde_json::Value` needs `cargo add serde_json`.